**Q: Our admin enabled Skills in Claude for the whole company. Am I stuck with a fixed set, or can I pick my own?**

You can pick. Once Skills are enabled for your organization, you manage your skills as an individual member. Open your skills, then add or remove skills as you need them. You can also upload your own skills.

This depends on the organization-level setup being complete. On Enterprise plans, an Owner must have turned on both code execution and Skills, and members won't see Skills until both are on. The Claude for Financial Services Skills, such as DCF modeling and comps analysis, have one more condition: they are in research preview and available only to Claude for Financial Services users who sign up on the waitlist.